Usage from a self-hosted Claude Managed Agents server can be attributed by Anthropic to a single session, agent, or environment when model calls go to the Claude API. What travels is a set of server-generated IDs: free of names and content, though each encodes when the server created it. An operator has no setting to stop them. Up to three headers carry the IDs: `anthropic-managed-agents-session-id` for the session served, `anthropic-managed-agents-agent-id` for its agent, and `anthropic-managed-agents-environment-id` for its environment.